**Does this HTTP object touch the SDK?**

A project calling the Claude API may use `httpx` for unrelated work, and that use can remain after an upgrade. What matters is whether an object goes into or comes out of the `anthropic` Python SDK 1.x. A custom transport, an auth flow, an event hook or any other object that crosses that line must come from `httpx2`. References to `Transport`, `AsyncTransport` or `ProxiesTypes` likewise switch to the names that `httpx2` provides.

```python
import httpx2   # source of anything handed to or received from the SDK
```